Quiz nights hosted by a pub trivia bot last for hours, so its C# backend requests compaction, the Claude API's beta context-management edit sent with `Betas = ["compact-2026-01-12"]`. The developer marks a turn as successfully compacted whenever a compaction block shows up in the reply.

Presence alone is the wrong test, since a failed compaction is signalled by the block's `Content` being null. With the Anthropic C# SDK, loop over `resp.Content`, narrow each block with `TryPickCompaction`, and check that property:

```csharp
BetaMessage resp = await client.Beta.Messages.Create(betaParams);

foreach (BetaContentBlock block in resp.Content)
{
    if (block.TryPickCompaction(out BetaCompactionBlock? compaction))
    {
        bool failed = compaction.Content is null;
        Console.WriteLine($"compaction failed: {failed}");
    }
}
```

The check should stop at null versus not null. The content itself may hold secrets, so it is never printed, displayed or logged, even while diagnosing a failure.